**Domain** and **Token** are the two values to copy once an MCP tunnel exists. MCP tunnels are a research preview feature of Claude Platform for reaching private MCP servers from Claude. In the Claude Console, the developer opens the newly created tunnel and finds both values under **Connection**. The Domain looks like `abcd1234.tunnel.anthropic.com`. The Token is revealed with a click on the eye icon and can then be copied.